During a test run, the agent behind a craft brewery's batch-scaling tool listed its container's environment variables, and the developer saw every value she had passed in. She now wants to know which credentials belong there.

Self-hosted sandboxes in Claude Managed Agents (beta, header `managed-agents-2026-04-01`) involve two credentials, and their reach differs:

| Credential | Reach |
| --- | --- |
| The work item's `secret` | Issued by Anthropic for one session |
| The environment key | Access to every session in the environment |

What she saw is expected: the agent's commands can read the environment variables of the worker, the process that runs the session. With one sandbox per session, the secret therefore goes only into the sandbox serving that session, and it is never written to a log. The environment key stays out of the sandbox altogether, on the host that claims the work.